**Q: I heard Claude Fable 5 set a record on Hebbia's internal tests. True?**

Yes, by Hebbia's own account as reported on July 13, 2026. Hebbia, a maker of research and diligence software for institutional finance, evaluates each new Claude model on a finance-specific benchmark. Claude Fable 5 cleared two of its tests, one on question answering and citation finding over financial documents and one run through Hebbia's agent system, by the widest margin that applied AI researcher Joe Renner had measured. The model also posted the biggest accuracy gain that Hebbia's research team had recorded up to that point.